Claude Desktop 19.9903.1 is the minimum version that every device in a Claude Desktop on 3P deployment should run before Claude Code's built-in safety check ends on February 16, 2027. That check reviews actions in Auto mode when the model provider doesn't. After it ends, turns in Auto mode can fail on earlier versions. Administrators who install Claude Code on SSH hosts themselves should update those hosts first.